Last quarter Wei's research report listed twenty-three findings in no particular order, and an engineer asked which ones rested on a single interview. He wants the next report on his freight-tracking product to hold up under that question.

The synthesize-research skill, in the product-management plugin of Anthropic's anthropics/knowledge-work-plugins repository, aims for 5 to 8 key findings, ordered by priority, which it defines as frequency x impact. Every finding carries five parts:

- Finding statement: one clear sentence describing the insight.
- Evidence: quotes, data points or observations, with source attribution.
- Frequency: how many participants or sources support it.
- Impact: how significantly it affects the user experience or business.
- Confidence level: High (strong evidence), Medium (suggestive) or Low (early signal).

The frequency and confidence entries answer the engineer's question for each finding.